**What comes back after archiving a session thread**

Archiving a thread of a Managed Agents session with the Claude API (beta) gives you the thread's record in the response. Identifiers appear in `id`, `session_id`, `parent_thread_id` and `workflow_run_id`. Timestamps appear in `created_at`, `updated_at` and `archived_at`. The resolved agent definition is in `agent`, the execution state in `status`, timing in `stats` and cumulative consumption in `usage`. You can recognize the object by `"type": "session_thread"`. The Archive Session Thread endpoint names this return type `BetaManagedAgentsSessionThread`.